So that nobody has to guess which document may be sent and which stays in the plant, both kinds carry explicit labels. Anything internal is kept outside the sendable block, the delimited text meant for a customer or supplier: that covers internal notes, pricing-policy assumptions, lists of candidate suppliers, what the plant pays today and the figures block. The Claude for Manufacturing plugin then marks its internal cost sheet with `=== INTERNAL COST SHEET — NOT FOR CUSTOMER ===` at the start and `=== END ===` at the close.